`ant beta:organization:users` is the `ant` CLI group for the members of an Anthropic organization, with the verbs `list`, `update` and `remove`, backed by `/v1/organizations/users` in the Claude Admin API. Its counterpart for invites, `ant beta:organization:invites`, takes `create`, `list` and `delete` and is backed by `/v1/organizations/invites`. On both lists, `--limit` caps the number of results.

```bash
ant beta:organization:users list --limit 10
ant beta:organization:invites list --limit 10
```